"Publish to org," the button that submits a Claude plugin to the organization's library on Team and Enterprise plans, doesn't appear on every plugin. It may be missing because the organization has publishing turned off, or because the plugin isn't one you created. Three kinds of plugin can't be published: those shared with you, those installed from a marketplace, and those installed from your organization's library. If the plugin is your own, check with your organization owner.